Plain text where a full-screen Claude Security display was expected points to one of two situations. With no message, `TERM` may be `dumb` (or unset on Linux), output may go to a pipe or file, or input may come from one with `--yes`. Removing pipes and redirects, plus `export TERM=xterm-256color` on Linux, is the remedy. In the other case Node.js is absent or outdated, a `*` is in the plugin's path, or an error stopped the view. Scanning goes on, though one `Ctrl+C` ends it, and `claude-security --tui` announces this with "The full-screen view is off".